Step 2 of the amendment-history skill, titled "Read and index," comes from the commercial-legal plugin in Anthropic's claude-for-legal repository. It directs Claude to read each contract document in chronological order and pull out four things: the document type (base agreement, amendment number, addendum and so on), the execution date, the parties, and a list of provisions explicitly modified, added or deleted. Claude is also told to confirm that the parties match across documents and to raise a flag if a new party was added or a party name changed.